`oauth.authFlow` decides how Entra sign-in runs for one remote MCP server defined in `managedMcpServers` in Claude Desktop on 3P, under "Bring your own client" OAuth. It accepts two values. `browser`, the default, uses the system browser. `broker` uses the operating system's identity broker, which can satisfy Conditional Access policies that require a compliant or managed device, or token protection.

```json
"oauth": {
  "clientId": "<client-id>",
  "tenantId": "<tenant-id>",
  "scope": "api://<app-id>/<scope>",
  "authFlow": "broker"
}
```